**What does a single federation issuer look like in the list response? I want to match ours by name or URL.**

The example response of the Claude API's List Federation Issuers endpoint (`GET /v1/organizations/federation_issuers`) shows these identifying fields on an issuer, with its other fields omitted here:

```json
{
  "id": "fdis_01SDCCSbTxrXDpWc1phhtcfK",
  "issuer_url": "https://token.actions.githubusercontent.com",
  "name": "github-actions",
  "type": "federation_issuer"
}
```

In that example, `type` is `"federation_issuer"` and the `id` starts with `fdis_`. The `name` is `github-actions`, and `issuer_url` is `https://token.actions.githubusercontent.com`. You find these objects in the response's `data` array, so you can loop over it and compare `name` or `issuer_url` to locate the issuer you want.